A car-rental damage-report tool has grown beyond one configuration file. Its self-hosted Claude Managed Agents stack on Docker Compose uses the base file, an override file, and an extra file for egress. The engineer preparing a rollback first thinks of listing only the extra one, expecting the other two to need no mention.

When a stack uses extra Compose files, the `COMPOSE_FILE` environment variable must list every file. That includes `docker-compose.yml` and any `docker-compose.override.yml`. For a stack with the base file and an egress file, the terminal setup is:

```bash
export COMPOSE_FILE=docker-compose.yml:docker-compose.egress.yml
```

Because this tool also has `docker-compose.override.yml`, the engineer adds that name to the colon-separated list. The export belongs in the terminal where Compose commands run, both when replacing the new stack with the old one and when reapplying the idle cleanup limit later.